**Change Checklist: Editing the Proxy or DNS in Front of a Managed Agents Webhook Endpoint**

Claude Managed Agents notifies an application of resource state changes by POSTing to an HTTPS endpoint, registered in the Console under Manage → Webhooks. Routine infrastructure edits can stop those deliveries, so check these four points before merging one.

1. **Does any rule now redirect the webhook path?** Look for trailing-slash normalization, canonical-host rewrites and login redirects. Anthropic does not follow a redirect. The first `3xx` it receives disables the endpoint, that delivery is not retried, and `disabled_reason` becomes `auto-disabled: endpoint URL returned a redirect (3xx)`. The registered URL has to be the one that answers.

2. **Where will the hostname point afterward?** The address is judged at connect time, so a record that was correct on registration day proves nothing about today. Should the name resolve to a non-public IP, disabling is immediate, with the reason `auto-disabled: endpoint URL resolved to an invalid address`.

3. **Who can switch the endpoint back on, and what happens next?** Re-enabling is done in the Console and works for all three auto-disable triggers: the two above and sustained delivery failure. It does not bring back the gap. Events emitted during the disabled period are never replayed, so plan to list or fetch the affected resources.

4. **If a new endpoint replaces the old one, are its event types already selected?** An event goes only to endpoints that are subscribed to its `data.type` at the moment of emission. Adding `vault_credential.refresh_failed` a day after the cutover delivers nothing from that day, because subscriptions do not backfill. Set every type the application needs before it depends on the new endpoint.